**Worked example: checking a name before incorporating in France**

Suppose a founder plans to set up a company in France and has a name in mind. Before incorporating, that is, before registering the new company, she wants to know whether another business already uses the name. The Contract-Factory — Sociétés & SIREN plugin, listed on the Claude marketplace, covers this case.

*Step 1: add the plugin.* The plugin's marketplace page on claude.com carries an "Add to Claude" link. According to the listing, she does not have to create an account or sign up, and looking up the data costs nothing.

*Step 2: ask about the name.* She asks whether her chosen name is already taken. The listing describes this ability as a way to "check whether a company name is already taken before incorporating", and one of the plugin's tools is called `check_name_availability`.

*Step 3: look at any match.* If an existing company turns out to have the name, she can search for it by that name and request its profile. Among other details, the profile gives the company's legal form, its registered office, and whether it is active or struck off.

*Step 4: know where the answer comes from.* The records are official data sourced from the Registre National des Entreprises (RNE), France's National Business Register. They reach her through Contract-Factory, the provider of the plugin, which the English listing calls "a French company-formation platform" and the French listing calls a "plateforme française de création et de gestion de sociétés".